**Keeping example tool lines from being emitted as text**

When a system prompt for Claude Fable 5.1 includes a worked example with bracketed lines representing searches, the goal is for the model to treat those lines as templated tool output and not as words to write in its reply. Matching them to the application's real tool serves that goal. Before using a borrowed example, such as one demonstrating how to paraphrase and quote retrieved articles, find each line of the form `[web_search: ...]` and substitute the name of the tool your application provides.